**An oversized-image error with no position prefix**

When a Claude Messages API rejection reports that an image would be downsized but lacks a prefix like `messages.0.content.0`, the failing image came from a URL or file ID. Such images are examined after the fetch, and the error does not single one out. Position prefixes appear only for images embedded as base64. This difference applies to blocks whose `transformations` field sets `"oversized_image": "error"`.